**Reading the final response from a Claude Code hook**

Hook authors who need the final assistant response text can get it without parsing transcript files, starting with Claude Code 2.1.47. That release passes the text in the hook input itself, for the Stop hook and for the SubagentStop hook. The field that carries it is named `last_assistant_message`.